**Per-message effort with thinking turned off**

Per-message effort (Claude API, beta) changes the effort level through a `system` message. It returns a 400 error, stating that effort cannot change when thinking is disabled, in these combinations:

- Claude Opus 5 with `thinking: {"type": "disabled"}`
- Claude Haiku 5.5 with `thinking: {"type": "disabled"}`
- Claude Sonnet 5.5 with `thinking: {"type": "between_tools"}`

The fix is to send `thinking: {"type": "adaptive"}` or to omit the `thinking` field, named `Thinking` in the C# and Go SDKs.